Needing a person's approval before a tool runs usually points to a manual loop in the Claude API Go SDK. A project that already relies on the beta tool runner, `BetaToolRunner`, has another path that keeps the runner in place. It can deny an unapproved call at the point where the tool would execute, by gating the approval inside the tool's handler.